**More test cases, and a caution about the reported gain**

Repeating runs does not always help, and a reported gain may be higher than the true one. Claude Code 2.1.359 (January 5, 2027) addressed both points: it added a suggestion to use more test cases in situations where repeat runs won't help, along with a warning that the reported gain may run high. These additions were made in the `/claude-api` skill, to `build-eval` and to `/claude-api hillclimb`.